Three instructions shape a good webinar repurposing request in Claude Cowork: which pieces to write, whose voice to follow, and what to put first. With the webinar files in the working folder, a prompt that covers all three asks for pieces that open on the talk's best point and sound like the brand's published HubSpot blog: "Draft a blog post, a LinkedIn thread, and three short social posts from this webinar. Match the voice of our recent HubSpot posts, and lead each piece with the strongest point from the talk rather than a recap of the agenda."